**Finding the tool calls behind a surprising score**

A reviewer puzzled by a low grade on a Claude-powered agent needs to see what happened: which system prompt applied, which tools were called, what they returned and how the model responded. In the `/claude-api build-eval` workflow the route depends on the version of `report.html`. The lite report offers a link on each per-case row that opens the trace file holding the exchange. The full viewer displays the exchange together with the grade and the grading model's reasoning in its Transcripts tab.